**Decision guide: should this product get a marketing push?**

The content-strategy skill in Anthropic's Small Business plugin warns Claude about several situations in which strong-looking sales numbers argue for a push that the business shouldn't make. Three questions cover them.

**1. Did the product sell well because of demand that will recur?**
A peak in one month doesn't show that the month's marketing caused it, since seasonal demand may be responsible. The skill's bad example reasons that because widgets sold 10 units in March, they should be pushed hard in May.
- If the peak is seasonal, position the product for the same month next year.
- If it was a one-off spike, don't over-index on it. Heavy promotion of a slow mover that sold well once spends creative energy on something that doesn't resonate.

**2. Is it a leader in revenue only, or in profit too?**
Margin is the share of revenue left as profit. A cheap commodity product can out-earn a low-volume, high-margin service like consulting on total revenue while the service is far more profitable.
- If the comparison so far rests on revenue, ask which product brings in the most profit per unit and multiply each product's revenue by its margin.
- If margin leaders have been ignored in favor of volume winners, the plan is prioritizing busy-work over profit.

**3. Is there enough stock to meet added demand?**
A product may be selling fast while its inventory runs low, and a hard push could then create stockouts and frustration.
- If stock is low, flag it and suggest confirming inventory before pushing.
- Consider promoting a similar alternative, or pausing until restock.